**Is the rule ID enough for Workload Identity Federation in Claude Code?**

*I exported `ANTHROPIC_FEDERATION_RULE_ID` and assumed the rule already implies which organization I'm in.*

Don't set it alone. For Workload Identity Federation, Claude Code expects two environment variables set together: `ANTHROPIC_FEDERATION_RULE_ID`, which holds the federation rule ID, and `ANTHROPIC_ORGANIZATION_ID`, which holds the organization ID. The pairing runs both ways, so the organization ID also goes with a rule ID.

```bash
export ANTHROPIC_FEDERATION_RULE_ID="<federation-rule-id>"
export ANTHROPIC_ORGANIZATION_ID="<organization-id>"
claude
```

A third variable matters in one case. When your federation rule is scoped to more than one workspace, also set `ANTHROPIC_WORKSPACE_ID` to the workspace ID, so the token exchange knows which workspace to target.